**Case study: a parent company and three child organizations, in Java**

Suppose a company runs a parent organization with three children: North, South and Labs. North and South have access to project tags, the labels that attach a value such as a cost code to a project. Labs doesn't. An engineer uses the Java SDK and the parent's key to call the Usage and Cost Analytics API, whose reports by project and project tag are in beta (header `analytics-usage-cost-2026-08-24`).

**First attempt: group by project.** The response is a `400`. The request reads Labs, and a parent's request by project is rejected when an organization it reads lacks access to project tags. The engineer names North and South in `organizationIds`, the Java form of `organization_ids`, and leaves Labs out. This removes that one cause, while the other rules for parent organizations stay in force.

**Second attempt: group by project tag.** Another `400` comes back, with a different cause. Grouping or filtering by project tag isn't allowed with a parent's key, so the engineer switches to North's Analytics API key for North and South's key for South.

**Third attempt: South's key.** If South never created the tag key that the request groups by, this call fails too. The tags page at https://claude.ai/admin-settings/tags shows the tag's name to check the key against.

**What about Labs?** Its own key also returns `400` for a project tag report, because the organization has no access to the feature. The support article "Track spend by cost code with project tags" covers who has access.